"Best for skill" is one of the output preferences handled by the content-strategy skill in Anthropic's Small Business plugin (GitHub repository anthropics/knowledge-work-plugins). When the owner has stored this preference, the skill delivers its 30-day content brief as the visual artifact, an HTML page in the house style. The stated reason is that "this output is a decision page, not prose."